Carlos started a repeating check on his pull request in Claude Code and let Claude decide how long to wait between runs. The pull request has since merged. He wants the checking to stop, and he also wonders whether a forgotten one would run forever.

He created a dynamically scheduled loop, which is what `/loop` produces when it gets a prompt but no interval and Claude chooses the delay each iteration. A dynamically scheduled loop appears in the session's scheduled task list, so Carlos can ask Claude to list it or cancel it in plain words:

```text
List my scheduled tasks, then cancel the loop that checks the pull request.
```

A forgotten loop does not last indefinitely either. A dynamically scheduled `/loop` in Claude Code expires 30 days after it starts.